**Two user profiles for one end customer after a single create call**

Finding a duplicate user profile on the Claude API after creating just one can be the result of an SDK retry following a timeout. User profiles are the records that attribute requests to an end customer, created with `POST /v1/user_profiles`. The extra one does no harm and may be deleted. The ID to save and send on requests is the one the call returned, which is `profile.id` in this Python SDK example:

```python
client = anthropic.Anthropic()

profile = client.user_profiles.create(
    access_type="passthrough",
    external_user_details={"reference_id": "cust-8f2a1c", "country": "US"},
)
profile_id = profile.id
```